One token opens two endpoints: a bearer token for Claude on Amazon Bedrock (an Amazon Bedrock API key) works on `bedrock-mantle` and on `bedrock-runtime` alike. An administrator who denies long-term tokens on just one of them leaves the other reachable with the same token. Closing both takes a policy with two Deny statements:

| Statement covers | Denied action | Condition key |
| --- | --- | --- |
| `bedrock-runtime` | `bedrock:CallWithBearerToken` | `bedrock:bearerTokenType` |
| `bedrock-mantle` | `bedrock-mantle:CallWithBearerToken` | `bedrock-mantle:bearerTokenType` |

The prefix for `bedrock-runtime` is plain `bedrock:`.